Pressing Ctrl+/ (Cmd+/ on Mac) while a cell is selected brings up every keyboard shortcut in Claude Sheets, Claude's built-in spreadsheet. To swap one piece of text for another across the current tab or within selected cells, press Ctrl+H (Cmd+Shift+H on Mac), which is find and replace. That tool leaves three kinds of content unchanged: formula results, dropdowns, and checkboxes. Claude Sheets is a beta offered on Pro, Max, Ultra, Team, and Enterprise plans.